**We're wiring up the flow where a customer's Claude organization pays for the API calls our app makes. Can we point it at our biggest account on day one to check that it works?**

Begin with a test customer instead. With Linked billing, a beta feature of Claude Platform OAuth on the Claude API, a customer approves your app and their organization pays for that usage at its own rates. Anthropic's guide, "Link and bill a customer", has you link a customer and bill requests to them, and its starting point is a test customer.

The beta status is worth weighing too: endpoints, parameters, and behavior can change, and the service might not be suitable for production use. Only requests that send `billing_policy` need the beta header, `user-profiles-billing-2026-10-01`.